**Who builds the image that Claude Code sessions run on if we host them ourselves? And can we get this on our plan?**

You do. In a Claude Code self-hosted environment, Claude Code cloud sessions run on a runner image that your organization builds and maintains. Keeping that image working is therefore your team's job, and you can check a new image with a scripted session against a test environment before promoting it to production.

As for access, self-hosted environments are in public beta, and they are offered on Team and Enterprise plans. Check that your organization is on one of those two plans before you plan a rollout, and keep the beta status in mind.